An engineering director standardized her department's Claude Code setup by restricting which models developers may use, which left only an older Opus model available. Developers complained that when a request was flagged, the turn simply ended in a refusal and they had to start over by hand.

Updating to Claude Code 2.1.314 or later addresses this. That release, dated October 30, 2026, changed flagged requests to retry on another model instead of ending in a refusal in exactly this configuration: when `ANTHROPIC_DEFAULT_OPUS_MODEL`, `availableModels` or `deniedModels` leaves only an older Opus model, or no Opus model at all.

She does not have to loosen those three settings to get the retry. She asks developers to run `claude --version` and update if they are behind, and she tells them that a flagged request may now be retried on a different model from the one they started with.